**Identical setups, different timings**

Run an unchanged Claude API configuration over the eval twice and the two timings may not match, though nothing was edited between them. Suppose they land one second apart and a proposed change appears to save half a second. That saving sits inside the spread, so the honest report is "can't tell", and claiming either a win or "no change" would overstate it. The spread between those two baseline runs is what latency testing calls the noise.